**`forceLoginOrgUUID`**

`forceLoginOrgUUID` is a Claude Desktop policy key, available to Team and Enterprise administrators, that requires login to belong to a specific organization. Its default is null, and it accepts a string or an array. A single UUID string names one organization and also pre-selects it during login. An array of UUIDs accepts any listed organization, with no pre-selection. In both forms, login fails if the authenticated account doesn't belong to a listed organization.